**Claude's list of my sessions looks incomplete**

*I asked Claude in the Claude Desktop Code tab to list my sessions. The one I'm typing in isn't there, nothing archived shows up, and some older ones are missing. All of them are local. What gives?*

Each gap has an explanation. Claude never includes the session you're asking from. By default it sees the 20 most recently active sessions, so with more than that, the ones idle longest fall outside the list. Archived sessions are skipped unless you ask for them, so mention them explicitly if you want them included. The list draws only on local, SSH, and WSL sessions that the desktop app runs.